**Q: Some of our job actuals look suspiciously like the routing standard. How does quote-build in Claude for Manufacturing treat those?**

It ranks them lower than recorded actuals. Rung 2 of the `quote-build` skill's hours ladder is actual setup and run hours from closed production work orders for the part and operation, with `actuals_confidence: recorded` and each work order named. Actuals that the backflush check flagged `probable_standard` do not qualify, because they may be the routing standard posted under a work order number. The skill still shows them, along with their `confidence_reason`, and places them below a geometry-derived estimate (rung 3) and above first principles (rung 4). If the standard they echo belongs to a superseded routing, the skill states that as well.